A firmware engineer is uneasy about an agent pushing commits to her branch. If it changes something delicate, she needs to see what happened, reverse it, and either redirect the agent or call it off.

PR Steward, the beta agent in Anthropic's Claude Ship that works on failing checks, merge conflicts, and review feedback, provides for each of these. After every push, it comments on the pull request with what it changed and how to undo it. That gives her a record of the edit and a way back.

To steer the work, a developer comments `@claude` with an instruction. To have PR Steward step back, the developer comments:

```
@claude stop
```

Both controls are comments, so she can use them without leaving the pull request.